**Stopping Claude from editing Office files without asking**

*In the Excel, Word, and PowerPoint add-in, some members let Claude make changes without confirming. Can I disable that in Claude for Government? And is file attaching controlled nearby?*

Both controls sit on the **Microsoft 365 features** card on the **Config** page, and both apply to Claude for Microsoft 365 and start out on.

**Accept all edits** lets members switch into a mode where Claude makes most edits to the open file without asking first. Turn it off to remove that option, and be aware that doing so also turns off **Skip all permissions**.

**Attach files to chat** is the other one. It lets members add files to chat by picking, dragging, or pasting them.